**How do I ring-fence spend for our data science group?**

*Several groups share one Google Cloud project for Claude Models on Google Cloud (Anthropic managed). Data science runs big experiments, and I want their budget separate.*

Move that group into a Google Cloud project of its own, then set a spend limit on the Anthropic organization tied to that project. You set it on the Spend limits page in the Claude Console.

Creating a workspace for them in the shared project and limiting it won't do the job alone. IAM roles granted on a project give the team use of every workspace inside it, so they could spend through another workspace that their limit doesn't cover.